After an agent draws a sales chart and saves it as an image, Hana's reporting app has to display the picture. She would like to fetch it through the session that produced it.

`readFile(path, options?)` on the `Query` object does this in the TypeScript Agent SDK, v0.2.121 or later. It reads a file from the session's filesystem, and Claude Code resolves the path against `cwd`. For binary files such as images, Hana passes `{ encoding: 'base64' }`. Reads are capped at 1 MB by default, and `{ maxBytes }` changes the cap, up to a ceiling of 10 MB.

```typescript
const file = await q.readFile("charts/sales.png", {
  encoding: "base64",
  maxBytes: 5000000,
});
if (file === null) console.log("Chart unavailable");
```

A successful call resolves with an `SDKControlReadFileResponse`. The `null` check matters, because a permission denial, a missing file and a transport error all resolve as `null`.